anthropics/knowledge-work-plugins is a GitHub repository, titled Knowledge Work Plugins, that holds plugins for Claude. Its README describes them as "Plugins that turn Claude into a specialist for your role, team, and company." Claude Cowork is the product they are built for, and they are also compatible with Claude Code, so a user of either product can install them.